An exit code of `1` while tagging a Claude Code plugin release, together with a printed reason, means that the tag couldn't be created safely. The usual causes are a missing `version` in `plugin.json` or the marketplace entry, a tag of that name already in the repository, or a dirty working tree. The command behaving this way is `claude plugin tag`. To bypass the existing-tag check and the dirty-tree check, run it with `-f`, the short form of `--force`.

```bash
claude plugin tag -f
```